# How to turn on prompt caching with the Python SDK

Prompt caching reuses a processed prompt prefix across requests, and every active Claude model supports it. On the Messages API you opt in with `cache_control`.

**1. Add the top-level field.** This is automatic caching, the easiest route:

```python
import anthropic

client = anthropic.Anthropic()

response = client.messages.create(
    model="claude-opus-5-6",
    max_tokens=1024,
    cache_control={"type": "ephemeral"},
    system="You are an AI assistant tasked with analyzing literary works.",
    messages=[
        {
            "role": "user",
            "content": "Analyze the major themes in 'Pride and Prejudice'.",
        }
    ],
)
print(response.usage.model_dump_json())
```

The other route is explicit cache breakpoints, in which at least one individual content block carries `cache_control`.

**2. Pick a lifetime.** Entries last a minimum of 5 minutes by default, and every use renews that period. A 1-hour TTL (time to live) is available if 5 minutes is too short. The choice affects the write price: a 5-minute write costs 25 percent above base input tokens, while a 1-hour write costs 2x base input tokens. Reads cost a fraction of the base input price, with a separate multiplier per model.

**3. Measure the result.** In the printed usage, `cache_creation_input_tokens` reports new tokens written to the cache and `cache_read_input_tokens` reports tokens served from it. Watch both over many requests to judge the strategy. Adding `input_tokens` to those two gives the total input, because that field covers just the uncached portion after the last breakpoint.

**4. Plan for expiry.** No manual clearing exists. An unused prefix expires by itself after a minimum of 5 minutes of inactivity.